A recruiting tool parses hundreds of uploaded résumés in a background job and prefixes each delivery with the job number that it assigned. The developer reasons that the number proves the content came from the company's own system, and skips the checks applied to other tool output.

The number proves nothing about the text behind it. With async tools on the Claude Messages API, the first `tool_result` has `status: "running"` and names the job, and late results bring the output afterward. Repeating the ID can help Claude tell which call the output belongs to when several run at once:

```json
{ "type": "tool_result", "tool_use_id": "toolu_03", "content": "Job 25 finished. Extracted résumé text follows." }
```

A late result is still tool output, even when it repeats the job ID, so handle it as untrusted. Also leave applicant-written text out of the call's first running result, as with any text from sources outside your control.